**`group_by[]=description` is gone**

`group_by[]=description` split the cost report of Claude's legacy Usage and Cost API into lines labeled by a `description` string. The beta Usage and Cost Analytics API has neither the grouping nor the field. Structured dimensions do the job instead: `model`, `cost_type`, `token_type`, `context_window`, `service_tier`, `inference_geo`, and `speed`. Use any of them, or all seven in one request. `cost_type` and `token_type` exist only on the cost endpoint and don't count toward the five-dimension limit.